A librarian wants to ask patrons which evening hours would suit them. She can explain the questions in a few sentences but does not want to assemble each one by hand.

The build-a-form skill in the Paperform plugin for Claude fits her case, because it builds a new Paperform form from a description. Its listing says to use it when someone says "make me a form" or "build a survey", so she can write, "Build a survey asking patrons about evening opening hours," and describe the questions.

The skill follows four steps. It builds the form from her description, refines it, publishes it after confirmation, and shares the live link. Publishing waits for her confirmation, and the link is what she then passes to patrons.